A fleet-maintenance app summarizes repair logs with the Claude API. Its developer multiplied the token counts of the current higher-effort configuration by another tier's prices and concluded that this tier, even at low effort, costs too much.

The token counts came from the wrong effort level. In an eval-driven cost search, a candidate's cost is projected from billing texture: the tier's token prices times a measured token profile matched to the candidate's effort. A low-effort candidate therefore projects from a low-effort cell already measured. Borrowing the profile of the incumbent (the current passing configuration) at a different effort overstates the candidate by roughly the effort ratio.

One measured case read 2.8× too high this way, and the effort-matched projection reversed the verdict to cheaper than the incumbent. Redo the estimate with a low-effort profile before setting the tier aside.